A consultant has two clients starting Zoom projects in the same week. One is migrating an old internal tool that runs every aspect of meetings. The other wants a small utility that does a single job. She must pick a permission style for each.

The OAuth skill of the partner-built Zoom plugin, in Anthropic's knowledge-work-plugins repository, gives guidance on Zoom's two scope types. It advises Classic scopes, the broad ones such as `meeting:write:admin`, when an app needs broad access like full meeting management, when simpler scope management is preferred, or for legacy app migration. It advises Granular scopes, the narrower ones such as `meeting:write:meeting:admin`, when only specific permissions are needed, when implementing the principle of least privilege, or when building security-sensitive apps.

The old tool meets two of the Classic conditions, and the single-purpose utility meets the first Granular one.